Reliability engineer Sam wants traces from a service that calls Claude. He has two questions: which kinds of tracing Claude Code will suggest, and whether a non-personal credential can manage where the data goes.

Claude Code 2.1.309 made three updates to the `/claude-api` skill that bear on this. When asked to add OpenTelemetry, the skill now offers API tracing alongside SDK tracing. It also checks the live docs before saying a feature is unsupported. Finally, it was updated to reflect that service account keys and Workload Identity Federation tokens can now manage OpenTelemetry destinations.

Sam asks the `/claude-api` skill to add OpenTelemetry and is offered both kinds of tracing. For managing destinations, the skill recognizes either a service account key or a Workload Identity Federation token.